The workspace's compartment ID is a value that the sample key policy in Anthropic's customer-managed key guide requires. For Enterprise Frontier Safeguards (EFS, beta) on Claude Platform on AWS, that requirement sets the sequence. Create the workspace, then create the key in AWS KMS in the workspace's region, then register the key with Anthropic. Only after creation and registration can you select the key under the workspace's **Encryption key** setting in the Claude Console.